**Fitting Claude into code you already have**

To compare Claude with other models from a script written for the OpenAI SDK, a developer can use OpenAI SDK compatibility, a Messages API layer intended for testing and comparison. A Swift app built on Apple's Foundation Models framework can use Claude as its language model through the Apple Foundation Models package. Custom logic that should fire ahead of every outgoing request and again once the response returns plugs into the Anthropic SDKs as SDK middleware.